**Two routes to the network in an unrestricted agent**

An agent on Claude Managed Agents (beta) with no tool restrictions can reach outward in two ways. It can run commands that send requests to allowed hosts, which is `bash`. It can also get pages and search results through Anthropic's servers, which is `web_fetch` and `web_search`. Five file tools come alongside them: `write`, `edit`, `read`, `glob` and `grep`. All eight are on by default in the agent toolset, whose type is `agent_toolset_20260401`.